Last quarter's dataset may have been exactly right even though nobody wrote down what made it so. For a developer setting up an outcome in Claude Managed Agents (beta), where a grader scores an agent's artifact against written criteria, such a known-good example is a usable starting point. The developer has Claude analyze the dataset and converts the analysis into explicit, gradeable criteria. Those criteria become the `rubric` of the `user.define_outcome` event.